A score of 100.0% was the recorded result of the three leg-counting questions in the Claude Cookbook's "Building evals" recipe (March 3, 2024), whose code sets `MODEL_NAME` to `claude-opus-4-8`. The figure comes from a Python list of True/False grades: their sum divided by their count, times 100. Each grade is an exact match between an output and its golden answer, the reference stored in the `eval` item. Outputs are lined up with those items by `zip(outputs, eval, strict=False)`.

```python
def grade_completion(output, golden_answer):
    return output == golden_answer

grades = [
    grade_completion(output, question["golden_answer"])
    for output, question in zip(outputs, eval, strict=False)
]
print(f"Score: {sum(grades) / len(grades) * 100}%")
```